**Retrieval Augmented Generation (RAG) for database schemas**

Retrieval Augmented Generation, or RAG, is the technique that the Claude Cookbook guide "Text to SQL with Claude" (September 23, 2024) applies to complex database schemas. Text to SQL converts a natural language question into a SQL query, and the prompt sent to Claude includes schema information. RAG dynamically retrieves the schema information most relevant to the user's query, so the prompt carries that selection instead of every table and column. The guide's reason is that sending the whole schema each time becomes impractical as databases grow larger and more complex.